The Claude Code native install on Windows has two commands, one for each shell. In PowerShell, run:

```powershell
irm https://claude.ai/install.ps1 | iex
```

In CMD, run:

```batch
curl -fsSL https://claude.ai/install.cmd -o install.cmd && install.cmd && del install.cmd
```

The prompt shows which shell is open. PowerShell displays `PS C:\`, while CMD displays `C:\` without the `PS`. Check it before choosing a command.